To cover the whole company, a coffee roaster's export script loops over the staff directory and asks for cloud conversations ten people at a time. Every employee is included, yet the total stays lower than the company-wide count, and many Slack conversations with Claude are absent.

The script passes `user_ids[]` to the Compliance API endpoint `GET /v1/compliance/apps/sessions/remote`. That filter takes 1–10 IDs, obtained from List organization users, and matches only a session's owning user. A session owned by an agent has no owning user, so setting `user_ids[]` excludes all of them, including a Claude Tag session started by a Slack mention. No batch of employees will ever match those.

The fix is to drop the loop and list without `user_ids[]`, which returns user-owned and agent-owned sessions alike. The endpoint is for Claude Enterprise organizations and needs a Compliance Access Key with the `read:compliance_user_data` scope.